Suppose Claude Tag requests `/admin` on `example.com` in an Anthropic-hosted environment, and the only rule naming that host, in any Bundle at any precedence level, allows just `^/docs/`. Nothing matches, and Agent Proxy refuses the request because an allow entry restricts the host to some paths. A restriction to some methods works the same way. If the entry were for `*` or limited only by port, it wouldn't count, and the host would be treated like any other: the request passes only when the environment's network access setting permits it. This applies to the beta, Claude Enterprise-only Claude Tag API.